**I assumed the "internal operations and runbooks" scenario in the Zoom plugin's macOS Video SDK material was only about incident response. Is that all it covers?**

Incident response is one of two uses. The scenario describes controlled sessions for both incident response and executive communications, which the Zoom plugin shortens to "executive comms." It adds a second point as well: detailed telemetry and recovery procedures are integrated into the app. Internal operations and runbooks is the last of five high-level macOS Video SDK scenarios in the Zoom plugin, which is a partner-built Claude plugin for Zoom integrations in the anthropics/knowledge-work-plugins GitHub repository.